**Q: A `503` comes back from `/cma-server/readyz` on one of our self-hosted Claude Managed Agents server pods. Who's supposed to act on that?**

Whatever is choosing which pod gets the request. Traffic must go only to servers that are ready, so a pod that answers `503` on that path should be skipped.

On Kubernetes, the `cma-server` Service already sends traffic only to ready servers, so a load balancer or ingress that routes through the Service has this handled. The work becomes yours when the load balancer reaches the pods directly. In that design, configure it to probe `/cma-server/readyz` on each pod and to skip any pod that returns `503`.